**Where to find the reprice plan and the repricing code**

Per-transaction adjustments for an ASC 845 swap reprice end up in `reprice_plan.json`, and the variables ready to be executed with `setManualFiatValue` end up in `reprice_mutations.json`. Both files come from `orchestrate_reprice.py`, which also shows a preview on stdout. Anyone who wants the canonical repricing implementation, or repricing alone with no orchestration, can read or run `reprice_swaps.py` directly. The two scripts ship with the tres-asc845-swap-reprice-skill in the TRES Finance plugin for Claude Code.